**Q: I noticed m5-onboard bundles pyserial but makes me pip-install esptool. Why the inconsistency, and how does it find esptool afterwards?**

The reason is licensing. The m5-onboard skill in Anthropic's cwc-makers plugin intentionally does not vendor `esptool`, the flashing tool, because it is GPLv2+. Leaving the GPL code in the user's pip-managed environment keeps the repository cleanly Apache-2.0. The bundled pyserial is BSD-3-Clause, which the skill describes as Apache-compatible.

`esptool` is declared in `requirements.txt`. The skill checks that it is importable and calls it in subprocesses as a module of the current interpreter:

```python
importlib.util.find_spec("esptool")
[sys.executable, "-m", "esptool", ...]
```

The subprocess inherits user-site, so the pip-installed module imports cleanly.